**How long a managed agent's transcript is kept**

A transcript stays in place until the developer deletes it, because the session it belongs to is a stateful resource. That is how sessions work in the beta Claude Managed Agents product, including sessions whose agents call Model Context Protocol servers through the MCP connector. Zero data retention, or ZDR, is not available for this product, apart from self-hosted Managed Agents operating under Legacy ZDR.